Felix supports a data engineering team and wants one consistent auto-compact window across everyone's Claude Code sessions. He deployed the managed `autoCompactWindow` key, but a few people still run with their own value from shell profiles and launch aliases.

That happens because `autoCompactWindow` in managed settings is only a default. A developer can change it with the `--autocompact` flag or the `CLAUDE_CODE_AUTO_COMPACT_WINDOW` environment variable.

To limit the choice, Felix sets a value for `CLAUDE_CODE_AUTO_COMPACT_WINDOW` under the `env` key in managed settings. A managed `env` value for that variable also overrides the `--autocompact` flag, so it addresses both routes. One exception needs checking: Desktop sessions and self-hosted runner sessions have their own rule for which value takes precedence, so Felix shouldn't assume the result there matches terminal sessions.